**Q: Four of us are traveling together and everyone has opinions. Once Claude makes the itinerary, how do I get it to the group and handle their changes?**

Claude creates artifacts that can be shared, as well as files that open directly in workspaces such as Google Drive. That makes it easy to send the travel itinerary to your companions and collect their input. Once the feedback is in, you have two ways to act on it. You can make adjustments directly in the file yourself, or you can go back to your chat with Claude and ask it to do additional research or make the changes.